**How do I get a Managed Agents output file onto my machine?**

*Agent finished and said it saved `report.html`. Python SDK. What now?*

List the session's files through the Files API (beta), pick the one named `report.html`, download it by ID, and write the bytes to disk. Claude Managed Agents persists only files the agent writes to `/mnt/session/outputs/`, and listing with `scope_id` requires the Managed Agents beta header.

```python
from pathlib import Path

outputs = client.beta.files.list(scope_id=session.id, betas=["managed-agents-2026-04-01"])
report = next((f for f in outputs.data if f.filename == "report.html"), None)
content = client.beta.files.download(report.id)
Path("report.html").write_bytes(content.read())
```

Here `client` is your `Anthropic()` client and `session` is the finished session. The `next(...)` lookup returns `None` when no file matches, so check `report` before calling `download`.